"Reliable knowledge cutoff" means the date through which a Claude model's knowledge is most extensive and reliable. For the current lineup and the legacy Claude Opus 5, the dates are:

- May 2026: Claude Opus 5
- Jun 2026: Claude Fable 5.2 and Claude Haiku 5.5
- Oct 2026: Claude Opus 5.6 and Claude Sonnet 5.6

Claude Opus 5 also has May 2026 as its training data cutoff, so its two cutoff dates coincide.